**Couldn't the IRC solve its messy health data by standardizing what gets collected within each country?**

Not according to Kristy Crabtree, global lead of technology for programs at the International Rescue Committee (IRC). She told Anthropic that even within a single country, the IRC has no chance of changing all the indicators that the Ministry of Health decides to collect, or its means of collecting the data. Ministries of health are organized differently from country to country, some more top-down and some more local. What they choose to track might stay static, or it might change rapidly depending on who is in leadership at the local, subnational or national level. Crabtree gave these as reasons why frontline health data is hard to work with.